**A retry you must write yourself, with a side effect to plan for**

Nothing is resent automatically after a Claude model later than Claude 5.5 returns output that doesn't match a structured outputs schema. Your application issues the second request, which has a chance of working since the original was valid. Keep in mind that any server tools may have executed the first time and can execute once more. The Claude API stop reason that calls for this manual retry, and that the SDK doesn't retry, is `schema_enforcement_failed`.